Amelie, a designer on macOS 27.1, wants Claude to operate a drawing tool for her from the terminal. A prompt tells her that a permission called Accessibility is required, and she scrolls through System Settings unsure which entry that means on her Mac.

For computer use in the Claude Code CLI, the feature that lets Claude control apps on macOS, Accessibility is the permission behind clicking, typing and scrolling. On macOS 27.0 to 27.2 the entry to look for in System Settings is **Device Control and Data Access**. Amelie grants that one, also grants Screen Recording so that Claude can see the screen, and selects **Try again** in the Claude Code prompt. The name applies to versions 27.0 through 27.2 only. From macOS 27.3 on, the permission is granted through **System Settings > Privacy & Security > System & App Protection Override**.